**Archive Session Thread (Claude API, beta sessions API)**

Archive Session Thread archives one thread of a session in the Claude API's beta sessions API. It is called with POST on the thread's path plus an `/archive` suffix:

```http
POST /v1/sessions/{session_id}/threads/{thread_id}/archive
```

Its method sets it apart from List Session Threads, Get Session Thread, List Session Thread Events and Stream Session Thread Events, which all use GET. The placeholders `{session_id}` and `{thread_id}` stand for the session and the thread to be archived.